**`dangerouslyAllowReadOfProfileExclusions` in Anthropic Sandbox Runtime**

`dangerouslyAllowReadOfProfileExclusions` is an option that a program embedding Anthropic Sandbox Runtime (srt) on Windows (alpha) passes to `initialize()` to open a protected store in the user's profile to its sessions for reading. It is not a configuration key. The option admits an `allowRead` path that is a protected path or lies inside one. It never admits a write root, or any path above an exclusion from the profile read grant.

```js
SandboxManager.initialize(config, askCallback, false, { dangerouslyAllowReadOfProfileExclusions: [path] })
```